A marketing manager at a children's clothing shop believes sales are slipping away because shoppers ask something before buying and never hear back. She wants to know what is stopping them and to reach out again.

The chatway-shopify-pre-purchase skill, included in the Shopify Customer Support by Chatway plugin in the Claude marketplace, is described for this. According to the listing, it finds unresolved Shopify pre-purchase questions in Chatway about Shop Pay, discount codes and product variants such as unavailable sizes. It then groups them by what is blocking the customer and drafts follow-ups. For her, that means seeing the open questions sorted by obstacle, so that shoppers held up by a missing size are separate from those stuck on a discount code.